**Q: Connection dimension, Creative Value Lens: definition?**

Human Connection, or Connection for short, is the relationship that a creative work facilitates. It is one of the three kinds of value named by the Creative Value Lens, an analytical tool in Claude Academy's AI Fluency for Creative Work course. Keep it separate from Creative Expression, which refers to the experience a work produces, and from Distinctiveness, which covers what sets a work apart from every other. To assess Connection in a piece, ask what relationship that piece makes possible. Connection is also the dimension that authenticity ties to most directly.